Some MCP tunnels in Claude Enterprise have to be replaced, because an in-place upgrade isn't possible for them. These are the tunnels deployed with version 2 or earlier of the Helm chart, and those deployed from the research preview's Docker Compose file. To tell whether a tunnel falls in this group, open its page under **Organization settings > Tunnels** in claude.ai and look for the banner that reads "This is a beta tunnel".